# Worked Example: Ranking Two Initiatives with RICE

The `roadmap-update` skill belongs to Anthropic's Product Management plugin, in the GitHub repository anthropics/knowledge-work-plugins. One prioritization method it offers is the RICE score:

```
RICE = (Reach x Impact x Confidence) / Effort
```

Reach is a concrete count of the users or customers affected in a given time period. Effort is person-months of work, counting engineering, design and any other function involved. The other two inputs use fixed scales. Impact, judged per person reached, is 3 for massive, 2 for high, 1 for medium, 0.5 for low and 0.25 for minimal. Confidence applies to the reach and impact estimates: 100% is high and backed by data, 80% is medium with some evidence, and 50% is low, a gut feel.

Take two hypothetical initiatives. Initiative A reaches 500 users per quarter with high impact, rests on some evidence, and needs four person-months. Initiative B reaches 2,000 users per quarter with low impact, is backed by data, and needs two person-months.

```
A: (500 x 2 x 80%) / 4 = 200
B: (2000 x 0.5 x 100%) / 2 = 500
```

B ranks above A even though each of its users gains less, because it reaches four times as many people, has firmer evidence and costs half the effort.

The skill recommends RICE when a team needs a prioritization that is quantitative and defensible, and it considers the method good for comparing a large backlog. It also warns that RICE serves less well for strategic bets, where impact is hard to estimate.